The initiating-coverage skill in Anthropic's anthropics/financial-services repository states a principle about layout: good equity research reports are text-dense with lots of illustrating images. It puts numbers on this, giving 60-80% page coverage and 1+ chart per page. In line with that view, the skill's Task 5 (Report Assembly) has Claude create a text-dense Word report with charts interspersed every 200-300 words, drawn from the chart files generated in Task 4.